**Zero data retention (ZDR) and Claude Managed Agents**

Zero data retention, abbreviated ZDR, does not cover Claude Managed Agents, the beta feature on the Claude API. One exception exists: self-hosted Managed Agents is eligible under Legacy ZDR. Outside that case, the product is not eligible. A Managed Agents session is a stateful resource, and its transcript persists until you delete it.